**Q: Our clinic has a heavy caseload and I'm torn between Guide and Assist in Anthropic's legal-clinic plugin. How do they differ?**

They differ in who produces the substance. Both are settings on the plugin's pedagogy dial, which controls how much the skills do for students.

In Guide, the default, the skill produces structure, students fill in the substance, and the skill gives feedback. The cold-start interview describes it as balanced and says most clinics start there.

In Assist, the skill produces the work product, and students review it, edit it and learn by seeing. The interview describes Assist as the fastest, most productive and least pedagogical option, and as good for high-volume clinics.